A theater projection designer needs a backdrop that feels wild but never collapses into mess. He wants to know what kinds of mechanisms produce that tension in code. Anthropic's algorithmic-art skill, from the anthropics/skills GitHub repository, covers this under the theme of controlled chaos.

The skill has Claude first write an algorithmic philosophy, a manifesto that dictates what the p5.js program should do. If that philosophy is about controlled chaos, Claude is told to consider three approaches:

- random variation within strict boundaries
- bifurcation and phase transitions
- order emerging from disorder

Controlled chaos is one of three example themes, alongside organic emergence and mathematical beauty. The suggestions are introduced with "consider using," because the skill holds that the algorithm should flow from the philosophy and express the vision for the particular request rather than be picked from a menu.